# Onboarding Memo: Credentials for the Claude Admin API and Compliance API

To new members of the platform team: our scripts call two organization-level Claude APIs, and each one takes its own credentials.

**The Admin API manages the organization.** On August 26, 2026, it became available in the `ant` CLI and in the Python, TypeScript, C#, Go, Java, PHP, and Ruby SDKs, under `client.beta.organization`. The CLI and SDKs read one of two credentials from the environment:

```bash
# An Admin API key
export ANTHROPIC_API_KEY="<admin-api-key>"

# Or an OAuth token with org:admin
export ANTHROPIC_AUTH_TOKEN="<org-admin-oauth-token>"
```

That release covered organization info, members, invites, workspaces and workspace members, API keys, rate limits, service accounts, workload identity federation issuers and rules, and customer-managed encryption keys. Usage and cost reports remained curl-only, as did the Claude Enterprise user-management and analytics endpoints. A later change matters for scripts that invite people: from January 7, 2027, API keys by default could no longer perform sensitive actions, such as inviting members, in a Claude Console organization, and an access token was the replacement.

**The Compliance API returns session transcripts.** Its local session endpoints, which cover sessions that run on users' machines, take a Compliance Access Key with the `read:compliance_user_data` scope. Two things changed on August 26, 2026:

- The session endpoints left beta for Cowork and Claude Code sessions.
- The local session endpoints began returning Claude Science sessions (`product_surface` value `claude_science`) and Claude for Microsoft 365 sessions in Excel, PowerPoint, Word, and Outlook (values that begin with `office_agents`). These were in beta for Claude Enterprise organizations and worked with the existing key and scope.